Chatbot guardrails, as Anthropic recommends them for Claude deployments, target three kinds of risk: misuse, out-of-scope queries and inappropriate responses. Preventing these matters for any deployed chatbot and especially for one used in customer service. Anthropic states that Claude is inherently resilient to such scenarios, so the guardrails are framed as additional steps that strengthen the chatbot. Anthropic's example customer support agent, which these recommendations accompany, runs on the model `claude-opus-5-6`.